# Architecture decision record: authenticating our MCP tunnel stack

**Context.** We want Claude to call Model Context Protocol (MCP) servers in our private network through an MCP tunnel on Claude Platform. The tunnel stack that we host (Cloudflare's cloudflared connector plus Anthropic's proxy) must authenticate to the Tunnels API, and two methods exist.

**Option A: manual.** We would provide static credentials ourselves. One is the tunnel token, taken from the Claude Console. The other is a server certificate, signed by a CA that we register in the Console.

**Option B: programmatic access.** This is the recommended method. Workload Identity Federation is configured when the tunnel is created. The stack then mints short-lived API tokens from our identity provider, fetches the tunnel token, and generates and registers a CA certificate automatically.

**Decision.** Option B. We meet its three requirements: permission to manage federation rules, a registered OIDC issuer, and a federation rule with the scope `workspace:manage_tunnels`. Had any been missing, Option A would have been the remaining choice.

**Network consequences.** The setup component needs 443 TCP to `api.anthropic.com` for provisioning and token rotation. Runtime traffic needs two more outbound paths: cloudflared to the tunnel edge at `198.41.192.0/19` and `2606:4700:a0::/44` on 7844 (both TCP and UDP), and the proxy to our upstream MCP servers as configured.

**Accepted risks.** MCP tunnels on Claude Platform are a research preview on the Claude API, and we request access at https://claude.com/form/mcp-tunnels. They come "as-is", without uptime, support or continuity commitments, and Anthropic may modify or discontinue them at any time. Cloudflare, the third-party network provider, gives no availability commitment for the underlying transport. The authentication method changes none of these terms.